Some Claude API keys act as a specific User or Service Account, and others are bound to neither. For a key acting as a User, the API reports an object whose `type` is `"user_actor"` and whose `user_id` is that User's ID; for an unbound key it reports `null`. The field carrying this answer is `principal`, found on the `BetaAPIKey` object of the beta organization API, which Disable API Key returns.